**How do I fetch our project's encryption key and bucket settings for Claude on Google Cloud's Agent Platform with curl? I was going to put our project ID in the URL.**

Use the project number instead, such as `123456789012`. The Claude API's Get Google-Managed Project Data Controls endpoint does not take the project ID.

```bash
curl https://api.anthropic.com/v1/organizations/providers/google/projects/$PROJECT_NUMBER/data_controls \
    -H 'anthropic-version: 2026-10-21' \
    -H 'anthropic-beta: google-managed-data-controls-2026-09-01' \
    -H "Authorization: Bearer $ANTHROPIC_API_KEY"
```

The endpoint is in beta, so requests must send `google-managed-data-controls-2026-09-01` in the `anthropic-beta` header. Your organization must also have proved that it owns the Google Cloud project. The response gives the project's keys and storage buckets with each region's status.